# How executor and advisor models are paired in the Claude advisor tool

The advisor tool (type `advisor_20260301`) lets one Claude model consult another while it generates a response. It is in beta, under the header `advisor-tool-2026-03-01`, on the Claude API, Claude Platform on AWS and Claude Models on Google Cloud (Anthropic managed). The model that carries out the task is the *executor*, and the model that supplies a plan or course correction is the *advisor*.

A Messages API request names the two models in different places. The top-level `model` field selects the executor, and the `model` field inside the advisor tool definition selects the advisor, as in this request fragment:

```json
{
  "model": "claude-opus-5-5",
  "tools": [
    {"type": "advisor_20260301", "name": "advisor", "model": "claude-fable-5-2"}
  ]
}
```

If the two models don't form a valid pair, the API returns a `400 invalid_request_error` that names the pair.

As a general rule, the advisor must be at least as capable as the executor and also at least as capable as Claude Sonnet 4.6. The exact set of accepted advisors is defined separately for each executor.

Claude Fable 5.2 and Claude Mythos 5.2, built for demanding reasoning and long-horizon agentic work, have the smallest set. As executors they accept only `claude-mythos-5-2` and `claude-fable-5-2`.

Five executors share a set of nine: Claude Opus 5.6 (for long-running agentic coding and knowledge work), Opus 5.5, Opus 5, Fable 5 and Mythos 5. Each of them accepts:

- `claude-mythos-5-2` and `claude-fable-5-2`
- `claude-mythos-5-1` and `claude-fable-5-1`
- `claude-mythos-5` and `claude-fable-5`
- `claude-opus-5-6`, `claude-opus-5-5` and `claude-opus-5`

The fragment above is valid because `claude-fable-5-2` is among the nine advisors for a Claude Opus 5.5 executor.